The engineering lead of a young software company sells to demanding corporate buyers but has only a few developers. He wants an example of a small team shipping faster without lowering its security bar.

Cogent, a cybersecurity startup, uses Claude to build its own product as well as inside that product. The Cogent case study on claude.com says the team developed an AI-driven software development lifecycle, meaning a process for producing software with AI built in. Claude is integrated into Cogent's engineering workflows from specification through implementation and review, so it spans the process instead of covering a single stage. The case study's claim is that smaller teams at Cogent can now move faster while maintaining the high security standards that its enterprise customers require.